Someone looking for a top-level `model` or `system` field on a session request in the Claude Managed Agents beta will not find one. The model, system prompt, tools, MCP servers and skills are defined first, on the agent. A session then points to that agent through the required `agent` field and names its environment through the required `environment_id`, for example `"env_abc123"`. Session-local changes to those agent fields use the `{type: "agent_with_overrides", id, version?, ...}` form of `agent`. The request that holds the five settings at top level, and the one to begin with, is CreateAgent.